Whichever of the two client types an app is, it has the same four scopes available when it signs people in with Claude (beta): `openid`, `email`, `profile`, and `offline_access`. A developer who wants billing scopes is dealing with Linked billing, which has a separate set. The four sign-in values are published in the discovery document at `https://identity.anthropic.com/users/.well-known/openid-configuration`, in the field named `scopes_supported`.